# Design note: what project files and added folders can change in Claude Code

Claude Code takes configuration from several places, among them the process environment, settings files, plugins, directories passed with `--add-dir`, and `.claude/skills` folders. Four changes in version 2.1.319 (November 6, 2026) narrowed what some of those places could contribute.

| Origin | What it could no longer do | Condition |
|---|---|---|
| A project's settings files, or a plugin | Switch auto mode's server-side check back on | The user had switched the check off outside the project |
| Settings files | Set `CLAUDE_CODE_PROXY_RESOLVES_HOSTS` | The host manages the network |
| An `--add-dir` directory | Supply `extraKnownMarketplaces`, and in interactive sessions `enabledPlugins` | Its own trust dialog had not been accepted |
| A `.claude/skills` folder below the starting folder | Load its skills from that nested position | The Bash sandbox is on |

Auto mode's server-side check is the server's review of tool calls. A user's choice to disable it, made outside the project, held against anything the project or a plugin specified.

For `CLAUDE_CODE_PROXY_RESOLVES_HOSTS`, the supported location on a host-managed network became the process environment.

An added directory started contributing its marketplace and plugin settings only after someone accepted the trust dialog for that directory itself. The `enabledPlugins` part of this rule was stated for interactive sessions.

Nested skills remained reachable with the sandbox on by two routes: launch Claude Code inside the folder that holds them, or move there with `/cd`.